# Choosing the Right Archive Request for Your Platform

Archiving a dream (a Claude API job that reorganizes a memory store) permanently hides it from the default list of dreams. The Dreams API is in research preview. The path always ends in `/v1/dreams/$DREAM_ID/archive`, while the host and credentials depend on where Claude is accessed.

**With an Anthropic API key**, call `api.anthropic.com` and pass the key as a bearer token:

```bash
curl https://api.anthropic.com/v1/dreams/$DREAM_ID/archive \
    -X POST \
    -H 'Content-Length: 0' \
    -H 'anthropic-version: 2026-10-21' \
    -H 'anthropic-beta: dreaming-2026-04-21' \
    -H "Authorization: Bearer $ANTHROPIC_API_KEY"
```

**On Claude Platform on AWS**, sign with SigV4 and name the workspace in a header:

```bash
curl https://aws-external-anthropic.$AWS_REGION.api.aws/v1/dreams/$DREAM_ID/archive \
    -X POST \
    -H 'anthropic-version: 2026-10-21' \
    -H 'anthropic-beta: dreaming-2026-04-21' \
    --aws-sigv4 "aws:amz:$AWS_REGION:aws-external-anthropic" \
    --user "$AWS_ACCESS_KEY_ID:$AWS_SECRET_ACCESS_KEY" \
    -H "x-amz-security-token: $AWS_SESSION_TOKEN" \
    -H "anthropic-workspace-id: $ANTHROPIC_AWS_WORKSPACE_ID"
```

**On Google Cloud (Anthropic managed)**, use a gcloud access token and put the project and workspace in the URL:

```bash
curl https://claude.googleapis.com/v1/projects/$ANTHROPIC_GOOGLE_CLOUD_PROJECT/locations/global/workspaces/$ANTHROPIC_GOOGLE_CLOUD_WORKSPACE_ID/invoke/v1/dreams/$DREAM_ID/archive \
    -X POST \
    -H 'Content-Length: 0' \
    -H 'anthropic-version: 2026-10-21' \
    -H 'anthropic-beta: dreaming-2026-04-21' \
    -H "Authorization: Bearer $(gcloud auth application-default print-access-token)"
```

All three requests share two header values, `anthropic-version: 2026-10-21` and `anthropic-beta: dreaming-2026-04-21`. The endpoint lists both headers as optional, the first as a string and the second as an array of AnthropicBeta values. A third optional string header, `anthropic-workspace-id`, appears only in the AWS command here.

The workspace is the detail to watch when a script moves between clouds: the AWS request carries it as a header, and the Google Cloud request carries it as a URL segment after `locations/global`. The direct and Google Cloud commands also declare their empty body with `Content-Length: 0`.